To make Claude Code run something automatically at a point in its lifecycle, you answer three questions in a JSON settings file, one level inside the other. When should it happen? That choice, for instance `Stop` or `PreToolUse`, is the hook event. Which occurrences count? A filter like "for the Bash tool" is the matcher group. What should run? A shell command, an HTTP endpoint, an MCP tool, a prompt, or an agent, at least one per group, is called a hook handler. The word "hook" alone names the overall feature.